**Avoiding an open network by omission**

Leaving network settings out of an environment create request in Claude Managed Agents (beta) might give that environment `unrestricted` access. To keep a cloud-hosted agent to a short list of necessary hosts, state the policy in every create request: include `networking` (`Networking` in C# and Go), make `networking.type` equal to `limited`, and allow no host beyond those the job requires.